Amara teaches an evening course on AI tooling and is preparing a handout. Students will need three things from Anthropic's GitHub project: worked examples to read, the formal rules of the format, and a blank starting point for homework. She wants to tell them exactly where each lives.

The anthropics/skills repository has one location for each. Skills are folders of instructions, scripts and resources that Claude loads dynamically for specialized tasks, and the repository is organized like this:

- `./skills` holds skill examples for Creative & Design, Development & Technical, Enterprise & Communication, and Document Skills.
- `./spec` holds the Agent Skills specification.
- `./template` holds a skill template.

Her handout can send students to `./skills` for the reading assignment, to `./spec` when they have questions about the format, and to `./template` when they begin writing a skill of their own.